`sandbox.excludedCommands` is a Claude Code setting that lists command patterns to run outside the Bash sandbox. Bash sandboxing normally limits where Claude's shell commands can write and which websites and servers they can connect to. A command excluded through this list is free of those limits. It is one example of a broader rule: turning Bash sandboxing on doesn't mean every command runs sandboxed, because some commands can still run outside it with no sandbox limits.